**Q: Setting up CloudTrail queries for Claude Managed Agents on Claude Platform on AWS. Which resources land in Data events and which in Management events?**

Split your queries by resource type. CloudTrail assigns each route one of the two event types.

Data events cover:

- sessions (`/v1/sessions`)
- environments (`/v1/environments`), along with the environment work routes under `/v1/environments/{id}/work`
- memory stores (`/v1/memory_stores`)

Management events cover:

- vaults (`/v1/vaults`), along with the credential routes under `/v1/vaults/{id}/credentials`
- webhooks (`/v1/webhooks`)

The HTTP method makes no difference within these groups. A read like `GET /v1/vaults/{id}/credentials` is still a Management event, and a destructive call like `DELETE /v1/environments/{id}` is still a Data event.